**Q: What is the Papermark plugin I saw in the Claude marketplace?**

Papermark is a plugin listed in the Claude marketplace at claude.com/marketplace/plugins/papermark. Its purpose, in the listing's words, is to "Manage your data rooms and tracked documents from Claude." The plugin connects Claude to your Papermark data room, which is Papermark's secure workspace for deal documents. Once the two are connected, you handle those rooms and documents by writing requests to Claude in natural language. The listing page carries an "Add to Claude" button for adding the plugin.